`push.negotiate = true` is one of the global git settings that a Claude Code self-hosted runner writes at startup when it is started with `--configure-git`. With this setting, git asks your git host which commits it already has before it packs a push. It requires Claude Code v2.1.257 or later. Self-hosted runners run cloud sessions inside your network and belong to self-hosted environments, which are in public beta on Team and Enterprise plans.